**Download File with curl on the Claude API**

Download File, in the beta Files API, can be called on the Claude API with one curl command. The request is a GET to `api.anthropic.com` with the File's ID in the path. It sends `anthropic-version: 2026-10-21` and passes the API key as a bearer token in the `Authorization` header. `$FILE_ID` holds the ID and `$ANTHROPIC_API_KEY` holds the key.

```bash
curl https://api.anthropic.com/v1/files/$FILE_ID/content \
    -H 'anthropic-version: 2026-10-21' \
    -H "Authorization: Bearer $ANTHROPIC_API_KEY"
```